**Reconnecting: the rule for async tools streams**

Reconnection is a normal part of reading a Claude Managed Agents session that has async tools, the mode in which the agent continues while calls run. The event stream can drop. The server can also end it with no error once several minutes pass without an event, as during one long call. Neither case shows that the turn has finished. The client connects again for as long as the turn is under way, and it reads the session's history to pick up the events that it missed.